A warehouse-logistics team runs its agent's sandbox on its own servers behind a strict firewall, and assumes the agent cannot open arbitrary web pages. Then a session shows it reading a site the firewall blocks.

In Claude Managed Agents (beta), the `web_fetch` and `web_search` tools run on Anthropic's servers, so a self-hosted sandbox does not limit them. An `unrestricted` cloud environment does not limit them either.

The control is `allowed_domains` (`allowedDomains` in Java and PHP, `AllowedDomains` in C# and Go), an allowlist set on each web tool. It should be set on both tools for every type of environment. On `web_fetch` it is a security control, because any URL the agent fetches can carry data to the site it points to. The team lists only the sites the agent needs there, such as its carriers' help pages.